**The action I asked for in Common Room contact-actions isn't allowed in our workspace. Is that something an admin has to change?**

Yes, a workspace admin can allow it under Settings > OAuth clients > Allowed actions. The contact-actions skill in the Common Room plugin tells Claude to stop when the action category isn't allowed, so the skill's instruction is not to proceed with that run. In the same step, where the action, destination and sender are picked, the skill also tells Claude to recommend one destination and say why it chose that one.